**I'm doing a review of tool permissions. What can each worker in the `diligence-grid` agent touch?**

The template in anthropics/claude-for-legal defines four tiers.

- `doc-reader` reads untrusted documents read-only, with `Read` and `Grep` and read connectors to Box, Google Drive and iManage.
- `extractor` also reads untrusted documents read-only, with `Read` and `Grep` and no connectors.
- The `normalizer` and orchestrator have `Read`, `Grep`, `Glob` and `Agent`, with no connectors except an optional read-only Definely one.
- `grid-writer` is the Write-holder, with `Read` and `Write`, no connectors, and no contact with untrusted documents.

The two document-facing workers return length-capped, schema-validated JSON, so the orchestrator and `normalizer` see only structured data.